**Per-wallet cost basis in TRES Finance: which query?**

Use `assetBalance`. The tres-cost-basis skill in the TRES Finance plugin for Claude Code marks this as important and says specifically not to use `organizationBalance` for the purpose. The `assetBalance` query returns one row per asset-wallet pair, and each row has a nested `costBasis` field that comes from `FifoCostBasisQuery`. A shortened version of the skill's query looks like this:

```graphql
query AssetBalanceWithCostBasis($limit: Int, $offset: Int) {
  assetBalance(limit: $limit, offset: $offset) {
    totalCount
    results {
      asset {
        symbol
        name
      }
      belongsTo {
        name
      }
      costBasis {
        totalCost
        totalRealizedGains
      }
    }
  }
}
```